**Does the `runc` RuntimeClass for self-hosted Claude Managed Agents appear by itself, or do I write it? If it's on me, what are the API version and handler?**

You create it. The object uses `apiVersion: node.k8s.io/v1` and `kind: RuntimeClass`, and both `metadata.name` and `handler` are `runc`, the standard container runtime used on nodes that can't run gVisor or Kata. Save this as `runc.yaml`:

```yaml
apiVersion: node.k8s.io/v1
kind: RuntimeClass
metadata:
  name: runc
handler: runc
scheduling:
  nodeSelector:
    cma.anthropic.com/sandbox-node: "true"
  tolerations:
    - key: cma.anthropic.com/sandbox-node
      operator: Equal
      value: "true"
      effect: NoSchedule
```

Then run `kubectl apply -f runc.yaml`. The `scheduling` block is not optional, because sandboxes can run beside your other workloads without it.